An escape-room booking service's developer has an environment ID printed in his terminal, but the server that should run the agent's tools still has no credential, and the Python response didn't include one.

He created the environment correctly for Claude Managed Agents self-hosted sandboxes (beta):

```python
environment = client.beta.environments.create(
    name="self-hosted", config={"type": "self_hosted"}
)
print(environment.id)
```

The Claude Console offers the same step: on the Environments page, click **Create environment** and select **Self-hosted** under **Hosting**. The missing piece is the environment key (`sk-ant-oat01-...`), which authenticates the worker process to its queue. The API cannot create it. He opens the environment in the Console and clicks **Generate environment key**, which applies even to environments made through the API.

Console-generated environment keys don't work when Managed Agents is used through a cloud platform; workers there authenticate with that platform's credentials.